Priya is building a back-office assistant for an online furniture seller, and she wants one heavy analysis task handed to a separate model call. She wonders whether to add a router, a sub-agent, or a custom hand-off.

In the reference commerce agents of Anthropic's anthropics/commerce-agents repository, there is one way to do it. Any second model call takes the shape of a `DelegateExtension`, defined in `commerce_common/delegation.py` (the full path is `commerce-common/commerce_common/delegation.py`). The main agent remains a single loop in which one model owns the conversation, with no router, classifier, or hand-off. A delegate is the side call: it gets a brief, returns one validated result, and the main model carries on. Priya should therefore write her analysis task as a `DelegateExtension` and not invent another pattern for calling a second model.